Before his team adds an email tool to Claude, an engineering lead at a logistics firm asks a simple question: has anyone checked who made this? For the Resend plugin, the Claude plugin marketplace answers in the listing's developer tier field, which reads Verified. The listing explains the label in one sentence: "Verified plugins come from developers whose identity Anthropic has verified." What the label tells him, then, is that Anthropic has confirmed the identity of the developer behind the Resend plugin, a set of agent skills for sending and receiving email with Resend. He can check it himself at https://claude.com/marketplace/plugins/resend, where the tier appears near the "Add to Claude" button along with a "Learn more" link about verified plugins.